The Product Pricing for Etsy plugin in the Claude marketplace comes with Makebox, which connects to `mcp.makebox.ai`, and five skills. The skills are `calculate-etsy-fees`, `explain-etsy-bill`, `free-shipping-price`, `offsite-ads-check` and `price-for-target-profit`. Each skill handles one kind of pricing or fee question that an Etsy seller might ask, and each has a description saying when it should be used.